Vivek Omar markets a language-tutoring service with students in several countries. He has to find subjects worth writing about, turn them into articles that rank in search, and offer them in more than one language.

Three commands in the SearchFit SEO plugin for Claude Code cover this sequence:

```
/create-topic
/create-content
/translate-content
```

`/create-topic` and `/create-content` research topics and generate SEO-optimized articles, that is, articles written with search ranking in mind. `/translate-content` handles multilingual localization, adapting content for other languages. Vivek can use the first two for research and writing, then the third for his other markets. SearchFit SEO is free and listed in the Claude plugin marketplace.